Suppose a streamed Claude Messages API response begins with output from the requested model, and then a refusal hands the request to a second model. An app that builds its next request from this turn can't copy every block back, because some of them must be omitted. The condition for this rule is that the first model wrote part of a streamed response. It belongs to server-side fallback (beta), and Anthropic's "Send the turn back" guidance names the blocks to drop.